# Design note: teardown safeguards for an EFS storage project on Google Cloud

**Context.** Our workspaces run on Claude Models on Google Cloud (Anthropic managed) with Enterprise Frontier Safeguards (EFS, in beta). They use customer-owned storage, which keeps Sealed Safety Data in a bucket in our own cloud account. A Terraform setup file defines Anthropic's grants on that bucket. This note records three rules for when we wind the setup down.

**Rule 1: account-level actions come last.** Canceling the subscription doesn't detach a workspace from the bucket, and deleting the project doesn't either. We finish the steps for leaving the bucket before taking either action.

**Rule 2: the setup file stays beside its state.** A repository cleanup must not delete the file. When Terraform has the state but not the file, its plan destroys everything still recorded there, and `prevent_destroy` can't block that any longer.

**Rule 3: the destroy is always targeted.** After the Anthropic account team confirms that Anthropic has stopped using the bucket, we run `terraform destroy` with five `-target` flags, one for each of these resources:

- `google_storage_bucket_iam_member.object`
- `google_storage_bucket_iam_member.list`
- `google_storage_bucket_iam_member.bucket`
- `google_storage_bucket_iam_member.review_object`
- `google_storage_bucket_iam_member.review_bucket`

The command also takes `-var` values for `project_id`, `project_number`, `organization_id`, `bucket_name` and `region`, copied from the most recent apply. The reviewer rejects any plan that adds a resource, changes a resource, or destroys something other than a `google_storage_bucket_iam_member` resource.